**Briefing: alphaXiv in the Claude marketplace**

alphaXiv is listed in the Claude marketplace at claude.com/marketplace/plugins/alphaxiv, where an "Add to Claude" link is provided. The listing sums up the product in one line: "Fast search and full-text access over arXiv pre-prints." A pre-print is a version of a research paper that is shared before formal publication, and full-text access means reaching the body of a paper, not only its title or summary.

*What the listing claims.* According to the listing, alphaXiv supplies fast retrieval tools that work across the millions of papers in the arXiv corpus. Retrieval here means finding the documents that fit a query. The listing names two kinds of retrieval. One is keyword search, which matches the words in a query. The other is embedding search, which represents text as numerical vectors and looks for text that is close in meaning. The stated purpose is addressed to people who work with agents: "Give your agent context on the latest research papers."

*What the listing includes.* Six tools appear under the Tools heading, in this order:

1. `answer_pdf_queries`
2. `get_paper_content`
3. `read_files_from_github`
4. `embedding_similarity_search`
5. `full_text_papers_search`
6. `agentic_paper_retrieval`

The listing gives these six tools by name only.